**`environment.yaml` and the disabled web tools in the daily-brief quickstart**

`environment.yaml` restricts the sandbox of the daily-brief agent, a Claude Managed Agents quickstart in anthropics/claude-quickstarts, so that it reaches only `slack.com` and the GitHub MCP server. The toolset's `web_search` and `web_fetch` run outside the sandbox and are not bound by that allowlist, so they are disabled in `agent.md`. According to the README, the two measures together leave injected text no route out except the destination Slack channel.